# Version checklist: which Claude Code release does an organization control need?

Administrators with a mixed fleet should compare installed Claude Code versions against the controls they depend on. Four controls with version floors follow, oldest first.

**v2.1.229 and v2.1.238: `disableCommandPluginSources`.** This key, read only from managed (organization-deployed) settings, blocks `command` plugin sources when `true` and needs v2.1.229. Its second effect, blocking marketplace `headersHelper` commands except for a marketplace that managed settings declare, needs v2.1.238. If unset, it takes its lead from `allowManagedHooksOnly`.

**v2.1.261: the `Organization policy` line.** Running `claude doctor` on a machine shows whether the organization's Remote Control setting got there. The line gives the place the policy was loaded from or the reason it wasn't loaded. A running session shows that line in `/status` when the policy didn't load.

**v2.1.286: disconnecting live Remote Control sessions.** On Team and Enterprise plans, an Owner can turn Remote Control off in Claude Code admin settings. Already-connected sessions on v2.1.286 or later then disconnect, each at its next refresh of the organization's policy. That refresh occurs roughly once an hour.

**v2.1.331 and v2.1.347: skills from MCP servers.** These skills require v2.1.331, or v2.1.347 when Claude Code runs on a cloud provider. The managed-only key `disableDirectMcpSkills` controls the ones from MCP servers other than claude.ai connectors. Team and Enterprise plans, or a cloud provider, turn them on with `false`:

```json
{
  "disableDirectMcpSkills": false
}
```

A value of `true` turns them off.